**In a Claude Code cloud session I see a plugin with `@synced` after its name. What is that, and will it clobber the one I installed with the same name?**

The suffix marks a plugin synced from claude.ai. Claude Code 2.1.239 (August 21, 2026) changed cloud sessions to list those plugins as `name@synced`, and it established that a synced plugin never overrides a plugin of the same name that you installed yourself. Your own copy is safe.

That release also made the synced name work with the enable and disable commands, so you can switch the synced plugin on or off by addressing it with the suffix:

```bash
claude plugin disable <name>@synced
claude plugin enable <name>@synced
```

Replace `<name>` with the plugin's name.